**Events tab (MCP Inspector web client)**

The Events tab of the MCP Inspector web client inspects a server's Events extension, identified as `io.modelcontextprotocol/events`. There you subscribe to the server's event types and watch occurrences arrive. Two conditions must hold for the tab to appear: the connection is modern era, and the server declares the extension. Legacy-era connections never show it, since the client does not send `events/*` requests on them.